A consultant named Tomasz is reviewing a client's Zoom Events integration. He notices that many permissions appear twice under nearly the same name, and he wonders whether the longer name gives access to more API calls.

The classic OAuth scopes reference in the Zoom plugin (part of Anthropic's knowledge-work-plugins repository) settles the question of API lists. An OAuth scope is a named permission an app requests. For Zoom Events files, hubs, registrants, reports, sessions and speakers, every scope comes in a plain form and an `:admin` form:

```
zoom_events_sessions:read
zoom_events_sessions:read:admin
```

Both members of a pair list the same associated APIs, sometimes in a different order. The two session read scopes, for instance, each include List sessions, List session polls and Get session livestream configuration. A few descriptions differ in wording; `zoom_events_file:write:admin` is labelled "account level".